Chidi, a backend developer at a ticketing company, wants Claude Code to work against the staging environment from a GitHub workflow. It needs the environment name and a database address, and the address is stored as a GitHub secret.

The Claude Code Base Action (`anthropics/claude-code-base-action`) passes custom environment variables to Claude Code through the `env` object inside its `settings` input, which accepts inline JSON or a path to a settings JSON file. Values in `env` are available during the Claude Code session, and they can reference GitHub secrets, so Chidi writes the secret's name in place of the address:

```yaml
- name: Deploy with custom environment
  uses: anthropics/claude-code-base-action@beta
  with:
    prompt: "Deploy the application to the staging environment"
    settings: |
      {
        "env": {
          "ENVIRONMENT": "staging",
          "DATABASE_URL": "${{ secrets.STAGING_DB_URL }}"
        }
      }
    claude_args: '--allowedTools "Bash(git:*),Read,Glob,Grep"'
    anthropic_api_key: ${{ secrets.ANTHROPIC_API_KEY }}
```